**New laptop, Ruby is installed and nothing else is. What are the install command and the require line before I can touch Claude Managed Agents?**

Both use the same word, `anthropic`. That gem is Anthropic's Ruby SDK, and it is the one to use for Managed Agents. Install it from the shell:

```bash
gem install anthropic
```

Then load it at the top of your script and build a client:

```ruby
require "anthropic"

client = Anthropic::Client.new
```

The Managed Agents calls sit under the client's `beta` namespace, for example `client.beta.agents.create`, `client.beta.environments.create` and `client.beta.sessions.create`. A client built with no arguments, as above, looks for credentials in the environment.